With her posting plan nearly used up, a furniture restorer is unsure what kind of post to make next. The follow-up run in the worked example for the social-content-engine skill, from Anthropic's small-business plugin, handles that question by looking at which earlier post drew the most comments. For the example's made-up HVAC company, it was a proof post, meaning one that shows a finished job, here an install pictured before and after. Claude points this out and asks the owner whether to continue from the date the calendar runs out, with more posts of that theme at the same cadence:

```
The Kirby Street before-and-after got the most comments by a distance.
Want me to extend from Jul 30 with more of the proof posts, same two a
week?
```

Jul 30 is the gap date and two a week is the pace the owner chose originally. The extension is offered as a question.